Additional checks that were previously out of reach are one use Epic sees for new AI capabilities like skills and MCP servers in its development pipelines. Epic's SVP of R&D, Seth Hain, paired this with an effort to improve the quality of the code the healthcare technology company ships. Speaking to Anthropic about trust in clinical AI, he placed both under the principle of "do no harm".